A translation agency is moving the link between Claude and its glossary server from one machine running Docker Compose to a Kubernetes cluster managed with Helm. The developer has a working settings file and wonders where its contents go now.

The Claude Enterprise MCP tunnel stack uses the same `mcp-proxy` fields in both deployments but reads them from different places. Docker Compose keeps them in `config/mcp-proxy.yaml`:

```yaml
log_level: warn
```

With Helm, they sit in `values.yaml`, indented under `gateway.config`:

```yaml
gateway:
  config:
    log_level: warn
```

The required `routes` map and any `upstream` settings move in the same way. If `values.yaml` already has a `gateway` key, the lines are merged into it, since Helm keeps only the last block of a repeated key. On a running install of either kind, editing the file is followed by applying the change.